A woman who runs an online shop for handmade ceramics wants to know two things: where her pages stand in ordinary search results, and whether AI assistants bring up her brand at all. She already works in Claude and would like to ask both questions there.

The Ahrefs plugin is listed in the Claude marketplace on claude.com under the description "SEO & AI search analytics". SEO means search engine optimization. According to the listing, the plugin lets a user research keywords, analyze backlinks (links from other sites to hers), track rankings and monitor brand visibility. That coverage extends across traditional search and AI platforms, so both of her questions fall within one plugin.

To get it, she opens claude.com/marketplace/plugins/ahrefs and selects "Add to Claude", which opens in a new tab.